A cautious infrastructure lead is willing to let her team ask an AI assistant questions about the company's machines, but she is not ready to let it change anything. She also doubts that the team needs every available function from the first day.

The official Automox MCP server, a Claude Desktop Extension that connects Claude to an Automox environment, has an option for each concern. Its Claude marketplace listing states: "Read-only mode and modular tool loading are supported via optional configuration." Read-only mode speaks to her worry about changes, which is a reasonable one given that the tool list includes delete_device and delete_policy. Modular tool loading speaks to the size of the set, which is 133 MCP tools across 18 domains. Both features depend on optional configuration, so she would need to configure them.